Deploying a Claude Enterprise MCP tunnel with Helm, Argo CD, or Docker doesn't confirm that the release is signed, because none of those tools looks at the signatures. The signatures do exist: the Helm chart, `tunnel-gateway`, and `tunnel-client` are each signed by Anthropic's release workflow. Checking them is a step you take ahead of every install or upgrade, using cosign 3 or later.